**Q: Checking my reading of the sample OOM runbook in Anthropic's claude-cookbooks: you raise the memory limit if it's lower than what the service needs, and the memory request can't exceed the new limit. Correct?**

Yes, on both points. The out-of-memory (OOM) runbook at `managed_agents/example_data/sre/runbooks/oom.md`, example data for the Claude Managed Agents cookbooks, makes the increase conditional: raise the container's memory limit if it is below the service's documented working set, the memory the service is documented to need. Its example is checkout-svc, which needs ~400Mi after the pricing cache warms, and it names 512Mi as "the standard next tier." The final triage step says to keep `requests.memory` at or below the new limit, so the request may equal the limit but must not be higher.